The bug had sat in the channel for nine days. Tomás, an engineering manager at a logistics company, knew why: nobody could drop their planned work long enough to reproduce it and track down the cause. From experience, he expected the eventual fix to be a few lines.

That imbalance is what Claude Tag addresses. A reported bug often stays open until an engineer can set planned work aside, and the investigation is usually most of the work while the change itself is small. With Claude Tag in the channel and the repository connected, someone replies to the report, and Claude does the investigation: it reproduces the bug, finds the cause and opens a draft pull request. An engineer then reviews the pull request and decides whether it merges.